Claude Platform's context editing feature removes chosen content, namely old tool results or earlier thinking blocks, from a conversation before the prompt reaches Claude. No model offers it outside of beta, so every request that uses it has to include this beta header:

```text
context-management-2025-06-27
```

The requirement is the same for both server-side strategies, tool result clearing (`clear_tool_uses_20250919`) and thinking block clearing (`clear_thinking_20251015`), and switching to a different Claude model does not lift it.